A publisher's tooling developer generates long annotated editions of classic novels overnight. Some editions need more than 128K tokens of output, so she splits each job into two calls and stitches the halves together with a script.

The 128K figure is the maximum output of Claude Opus 4.6 on the synchronous Messages API. Nobody is waiting on her overnight jobs, so the Message Batches API fits better: there, Claude Opus 4.6 supports up to 300K output tokens as a beta capability. She enables it by sending this beta header with her batch requests:

```
output-300k-2026-03-24
```

The higher limit applies to batches, not to synchronous calls. The same header also works for Claude Opus 5.5, Claude Opus 5, Claude Opus 4.8, Claude Opus 4.7, Claude Sonnet 5.5, Claude Sonnet 5, Claude Sonnet 4.6, and Claude Haiku 5.5.